**About to wire Salesforce into Claude Tag with JWT auth. Which hosts should I plan to list?**

List the host of the `instance_url` that Salesforce returns in its token response. With an `oauth2_jwt_bearer` credential in the Claude Tag API (beta, Claude Enterprise organizations only), a token response that has an `instance_url` restricts the access token to that URL's host. If the host is missing from `allowed_hosts`, the list of hosts that get the credential, no request gets the token.

You can skip the host of `token_endpoint`, the URL that exchanges the signed JSON Web Token for an access token. Claude Tag sends that request itself, not Claude. The same two rules hold for any service whose token response includes `instance_url`.